Every night, a small newsroom runs a shell script that sends headlines to Claude for tagging. The script assembles HTTP requests by hand and pipes each reply through a chain of text filters, and the operations engineer who inherited it is tired of fixing broken quoting.

The `ant` CLI fits this job. It is Anthropic's official command-line tool for the Claude API, meant for shell scripting and for interactive use at a prompt. It offers typed flags, which address the hand-built request side of the script, and response transforms, which address the reshaping of replies. The tool is released from `github.com/anthropics/anthropic-cli`, and its latest version is `2.24.0`. The engineer can get it from that repository's releases, try a request interactively, and then put the same tool to work in the nightly script.